**Q: Zoom Windows SDK, `YUVRawDataI420` incomplete type. Which include fixes it, and where does it go?**

Add `#include <zoom_sdk_raw_data_def.h>` to your renderer delegate header. That file holds the full definition of `YUVRawDataI420`, while `rawdata/rawdata_renderer_interface.h` only forward-declares the class. The Windows build-errors guide in the Zoom plugin for Claude shows the header like this:

```cpp
// YourRendererDelegate.h
#pragma once
#include <windows.h>
#include <cstdint>
#include <rawdata/rawdata_renderer_interface.h>
#include <zoom_sdk_raw_data_def.h>  // Full YUVRawDataI420 definition
```

In this example `<windows.h>` is first and `<cstdint>` is second, matching the include order that the guide calls mandatory in every file. The renderer interface header follows, and the raw data definitions header is included after it.